# Briefing: Beta Organization API Errors Whose Message Gives the Next Step

Three HTTP 400 errors in the Claude API's beta Organization API place their guidance in the error message. For these, the `error_code` identifies the kind of failure, and the message text supplies further direction.

**`human_review_not_available`.** The Workspace can't have human review set the way the request asked. Nothing was changed by the request, and the `message` explains what to do instead.

**`organization_not_eligible`.** This organization is not offered the feature. The `message` takes one of two forms: it names the kind of organization, or, when no kind is named, it says to contact your Anthropic account team.

**`too_many_report_groups`.** For a day covered by the report, usage falls into more groups than the report can return. The alternative endpoint to call is named in the error message.

By contrast, `invalid_tag_value`, also an HTTP 400 error, is defined by a fixed rule that a client can check before sending. It is returned when a tag value fails any of these conditions:

- It is a string between 1 and 256 characters long.
- It neither begins nor ends with whitespace.
- It does not start with `anthropic:`, whatever the letter case.
- It is free of control, line-break, invisible and blank-looking characters.

A project's tags accept `null` as well, and its effect is to remove a key's value.